# Reference card: first releases on Claude API version 2026-10-21

An Anthropic SDK ties its API version to its major version: requests use the API version that was current when that major version was released. Adopting `2026-10-21` through an SDK or the `ant` CLI therefore means installing the release in this table. Code with no SDK sends the HTTP header `anthropic-version: 2026-10-21` instead.

| Client | Package | First release on `2026-10-21` |
|---|---|---|
| CLI | `ant` | 2.0.0 |
| Python | `anthropic` | 2.0.0 |
| TypeScript | `@anthropic-ai/sdk` | 1.0.0 |
| C# | `Anthropic` | 13.0.0 |
| Go | `github.com/anthropics/anthropic-sdk-go/v2` | 2.0.0 |
| Java | `com.anthropic:anthropic-java` | 3.0.0 |
| PHP | `anthropic-ai/sdk` | 1.0.0 |
| Ruby | `anthropic` gem | 2.0.0 |

**Exception.** Calls on Amazon Bedrock to Claude models numbered 4.6 or lower stay on their current SDK version, since Bedrock offers `2026-10-21` only for Claude 4.7 and later models.

**Go paths.** From major version 2 onward, Go requires the version at the end of a module path. That accounts for `/v2` in the SDK row and for the CLI's module path, `github.com/anthropics/anthropic-cli/v2`.

**Java companions.** `anthropic-java-bedrock`, `anthropic-java-vertex`, `anthropic-java-aws`, `anthropic-java-foundry`, `anthropic-java-google-cloud` and `anthropic-java-mcp` each have a 3.0.0 matched to `anthropic-java` 3.0.0. Upgrade whichever ones the project uses at the same time.

**PHP command.** Use this to reach 1.0.0, because `composer update` on its own never leaves the existing version constraint:

```bash
composer require "anthropic-ai/sdk"
```